# Worked Example: An Analyst's Session with the DataHub Catalog

Suppose an analyst has added the DataHub Skills plugin to Claude and wants to understand a dataset, see what depends on it and improve its documentation. The plugin has five catalog slash commands, and this session touches each one.

The analyst begins with `/catalog-setup`. That command sets up the DataHub connection, installs the CLI (command-line interface) and configures authentication and default scopes.

Next comes `/catalog-search`, which searches the catalog and answers questions about the data. To learn what a change to the dataset would affect, the analyst turns to `/catalog-lineage`, the command for lineage, data dependencies and impact analysis. The datahub-lineage skill addresses those three tasks and also root-cause finding, pipeline mapping and questions about how data flows between systems. When datahub-lineage or datahub-search needs a catalog query run, it delegates to the metadata-searcher agent. That agent executes search, browse and lineage operations, retrieves entity metadata and returns structured results.

The dataset turns out to lack a description and an owner, so the analyst uses `/catalog-enrich`, which adds or updates descriptions, tags, glossary terms and ownership. The datahub-enrich skill lists those four kinds of metadata together with deprecation, domains, data products, structured properties and documents.

For data quality work on the dataset, the analyst finishes with `/catalog-quality`, which manages assertions, incidents and subscriptions.